**Q: My Zoom Video SDK bot on Linux calls `startAudio()` after joining. I figured that alone is what the sample bot does to get raw audio callbacks. Am I missing anything?**

One more call. In the Zoom plugin's Linux bot example (anthropics/knowledge-work-plugins), the delegate's `onSessionJoin` gets the audio helper with `getAudioHelper()`, calls `startAudio()`, and then calls `subscribe()`, which is there for raw audio callbacks. Mixed audio arrives in `onMixedAudioRawDataReceived`, where the `AudioRawData` object provides the buffer, its length and the sample rate.

```cpp
void onSessionJoin() override {
    IZoomVideoSDKAudioHelper* audio = video_sdk_obj->getAudioHelper();
    audio->startAudio();
    audio->subscribe();  // For raw audio callbacks
}

void onMixedAudioRawDataReceived(AudioRawData* data) override {
    char* buffer = data->GetBuffer();
    unsigned int len = data->GetBufferLen();
    unsigned int sampleRate = data->GetSampleRate();
}
```